`rules`, `behavior`, `mode` and `directories` are the fields that carry the content of a `PermissionUpdate`, the Python Agent SDK dataclass for updating permissions programmatically. `rules` holds a list of `PermissionRuleValue` objects for add, replace and remove operations on rules. `behavior` accompanies rule-based operations and is `"allow"`, `"deny"` or `"ask"`. `mode` holds a `PermissionMode` for the `setMode` operation. `directories` is a list of strings for adding or removing directories. All four are optional.

```python
rules: list[PermissionRuleValue] | None = None
behavior: Literal["allow", "deny", "ask"] | None = None
mode: PermissionMode | None = None
directories: list[str] | None = None
```